**`pattern=not_applicable` next to `kind=predecessor_missing`**

`pattern=not_applicable` is what the Claude API's diagnosis header shows in its pattern field when preserved thinking fails the chain check over a missing `thinking` block. The useful information sits in the kind:

```
kind=predecessor_missing; pattern=not_applicable
```

It means that a thinking block was removed from the middle of the replayed sequence while the rest of the conversation prefix was left intact. The matching output from the `prefix_diff.py` comparison script is `! messages[i] re-sent with a different set of thinking blocks`.